**Q: Where in `gateway.yaml` do I type the per-developer spend caps for the Claude apps gateway?**

Nowhere: the caps themselves are set through the admin API. What `gateway.yaml` holds is the `admin` block, which switches the feature on. With it, the Claude apps gateway enables `/v1/organizations/spend_limits`, which mirrors the Anthropic Admin API, and per-developer spend enforcement on `/v1/messages`. Omit the block and both are disabled.

```yaml
admin:
  write_keys:
    - { id: terraform, key: "${GATEWAY_ADMIN_WRITE_KEY_TF}" }
  read_keys:
    - { id: reporting, key: "${GATEWAY_ADMIN_READ_KEY}" }
  admin_groups: [platform-finops]
  blocked_message: request an increase at https://go.example.com/claude-limits
```

Both `write_keys` and `read_keys` are lists of `{ id, key }` entries, with each key referenced from an environment variable. `admin_groups` and `blocked_message` live in the same block.